Testing a telepresence kiosk for a museum, Diego calls the function that starts video and expects the remote guide to appear on screen. His own camera turns on, and the guide's picture never shows up.

The call did what it is meant to do. In the Zoom Video SDK for Linux, helpers such as `videoHelper` control only your own streams. This line starts the local camera:

```cpp
videoHelper->startVideo()
```

Seeing another participant is a separate step: the app has to subscribe to that person's VideoPipe. Diego therefore keeps `startVideo()` for sending the kiosk's camera and adds a subscription to the guide's VideoPipe to receive the guide's video. The video-sdk/linux skill of the Zoom plugin, in Anthropic's knowledge-work-plugins repository, lists this among its key learnings and points to `concepts/singleton-hierarchy.md` for it. Because Linux has no Canvas API, he also renders the received video himself.